`workspace_ids` and `api_key_ids` are examples of list filters in Claude's Usage and Cost Analytics API (beta). Most dimensions that can be grouped have such a filter, usable with or without grouping and limited to 100 values. Values in one filter join with OR, and separate filters join with AND. This Python SDK call, for a Claude Console organization, keeps only usage matching both the workspace and the key:

```python
import anthropic

client = anthropic.Anthropic()

rows = client.beta.organization.analytics.usage.list(
    starting_at="2026-09-01T00:00:00Z",
    ending_at="2026-09-08T00:00:00Z",
    workspace_ids=["wrkspc_01JwQvzr7rXLA5AGx3HKfFUJ"],
    api_key_ids=["apikey_01Rj2N8SVvo6BePZj99NhmiT"],
)
```